**Q: We run Claude in Microsoft Foundry and want to call an external tool through the MCP connector. What determines which data leaves our Azure environment, and where is that explained?**

The MCP connector's scoping controls it. For Claude in Microsoft Foundry hosted on Azure, the MCP connector is the integration through which an agent calls an external tool, and the way it is scoped governs what data leaves your Azure environment. The on-demand webinar "Claude in Microsoft Foundry: Tool Integrations in Practice" on claude.com explains how this works. The same session goes through the setup checks that get all five tools running correctly the first time: tool search, the MCP connector, web search, web fetch and structured outputs.